The examples bank of Anthropic's launch-your-agent skill acknowledges that community walk-throughs of Claude Managed Agents exist, including Substack and blog tutorials and a third-party onboarding repo. It rates them "fine as colour" and attaches a firm condition: Claude should always defer to the official docs and cookbooks for API shapes when helping a founder build an agent.